Yuki is designing a log format for network trouble in a Windows meeting app. Each line should say who was affected, which stream, in which direction and how badly. The Zoom Meeting SDK for Windows callback `onUserNetworkStatusChanged`, a method of `IMeetingServiceEvent`, supplies those four items as its four parameters:

```cpp
void onUserNetworkStatusChanged(
    MeetingComponentType type,    // What type: audio, video, or share
    ConnectionQuality level,       // Quality level
    unsigned int userId,           // Which user
    bool uplink                    // true=sending, false=receiving
) override
```

The `type` parameter names the stream, `level` is the quality value, and `userId` identifies the participant. For direction, `uplink` is true when the update concerns sending and false when it concerns receiving. The service quality example in the Zoom plugin of Anthropic's knowledge-work-plugins repository turns that flag into text with `(uplink ? "send" : "receive")`, which Yuki can copy into her log line.